**Recipe: from a YAML prototype to a Python function**

Many schemas for Claude structured outputs, the feature that keeps Claude's reply within a JSON schema, start as a quick experiment. This recipe begins in the `ant` CLI and ends in the Anthropic Python SDK.

**Prototype.** `ant messages create` reads a YAML request from a heredoc. The path to the schema is `output_config`, `format`, `schema`, with `type: json_schema` set on `format`:

```bash
ant messages create <<'YAML'
model: claude-opus-5-6
max_tokens: 1024
messages:
  - role: user
    content: Find the contact in "John Smith, john@example.com"
output_config:
  format:
    type: json_schema
    schema:
      type: object
      properties:
        name: {type: string}
        email: {type: string}
      required: [name, email]
      additionalProperties: false
YAML
```

**Port.** The same nesting becomes Python dicts, and YAML's `false` becomes `False`:

```python
import json
import anthropic

client = anthropic.Anthropic()
schema = {
    "type": "object",
    "properties": {"name": {"type": "string"}, "email": {"type": "string"}},
    "required": ["name", "email"],
    "additionalProperties": False,
}
response = client.messages.create(
    model="claude-opus-5-6",
    max_tokens=1024,
    messages=[{"role": "user", "content": 'Find the contact in "John Smith, john@example.com"'}],
    output_config={"format": {"type": "json_schema", "schema": schema}},
)
text = next(block.text for block in response.content if block.type == "text")
contact = json.loads(text)
```

**Decode.** `create()` leaves parsing to the caller. The last two lines find the first text block in `response.content` and convert its JSON string into the dict `contact`.

**Variation.** If the schema later gains constraints that the API doesn't support, pass it through `transform_schema()` from the `anthropic` package, which moves them into field descriptions. That function gives the transformed schema back without sending anything, so you can adjust it before the `create()` call. `client.messages.parse()` differs on exactly this point, because it sends the transformed schema.